The Managed Agents API, through which a developer defines reusable, versioned agent configurations for Claude, is supported on four platforms:

- Claude API
- Amazon Bedrock
- Claude Platform on AWS
- Claude Models on Google Cloud (Anthropic managed)

Each of the four lists the same status, Beta, and the same model coverage, all models. Amazon Bedrock comes with a caveat: some aspects of defining agents work differently there, and Claude Managed Agents for Amazon Bedrock has its own description of those differences.